After his administrator transferred his folders to a replacement laptop, a sales manager opens a project in Claude Desktop and no longer sees the list of price sheets he had added. A folder name is shown in a different row, and he assumes the sheets were lost.

This layout is normal after a copy of Claude Desktop on third-party (3P) data to a new device. In Claude Desktop 20.3155.0 or later, the app keeps the files that a user adds under **Files** in a folder. After the copy, the project's page lists that folder in the **Folder** row and does not list the files under **Files**.

To use the project from Chat, he includes this folder among those he selects again. He clicks **Add** next to **Folder**, selects **Choose a different folder** (or **Choose a folder** first, if the menu shows that), picks the folder, and starts a new conversation in the project.